The "report" button on shared Claude content is the in-product way to report it for blocking or removal. It applies to all content within a shared Claude conversation. Anthropic also runs a standalone reporting form with the same scope, so a person who finds something problematic in a shared conversation can use either the button or the form.